`product_feedback_enabled` is a boolean update type that can appear in the `updates` array of a `ClaudeOrganizationSettingsUpdated` activity in the Claude Compliance API (`GET /v1/compliance/activities`). It marks a change to the organization setting that lets members share product feedback with Anthropic. When `previous_value` is null, the setting had not been set for the organization before this change.

```json
{
  "type": "product_feedback_enabled",
  "previous_value": null,
  "current_value": false
}
```